**Q: We edited an MCP server's URL, and now `authorization_server_issuer` is null in the compliance feed. Is that a bug?**

That is expected. On the Compliance API's `mcp_server_managed_auth_updated` activity, `authorization_server_issuer` is the issuer identifier of the authorization server that an administrator has confirmed for the server's enterprise managed authorization, after the change. It is used with Claude-issued auth (`managed_auth_mode` "claude"), where identity assertions for the MCP server are issued only to that confirmed authorization server.

The field is null whenever none is confirmed. With Claude-issued auth, a change to the server's URL is one example: the value stays null until an administrator confirms an authorization server again. In modes other than Claude-issued auth, the field is always null.